**For the task list in Claude Academy's AI Capabilities and Limitations course, I put down "Writing" as one of my items. Good enough?**

Not quite. The "Mapping Your Current AI Use" exercise, where you list 4–6 tasks you've used AI for in the last two weeks, asks you to be specific, and "Writing" is the very example it gives of an entry that tells you nothing. Its example of a useful entry is "drafted a client email explaining a project delay".

Compare the two: the longer one says what was produced, who it was for, and what it had to explain. Replace "Writing" with the actual piece of work you did, described at about that level of detail.